When a trial participant misses visits and goes quiet, study staff can phone repeatedly at varying times of day, send certified mail, ask site staff or coordinators, and look through medical records for recent visits. Three further channels carry conditions: email requires permission from the institutional review board (IRB), text messages must be permitted, and the emergency contact person is approached per consent. This set of contact methods belongs to the lost-to-follow-up guidance in the clinical-trial-protocol skill of Anthropic's anthropics/healthcare repository.